Before a non-fillable PDF form is filled, each red rectangle in the validation images has to sit on an input area alone, with no text inside it, and each blue rectangle should hold label text. Checkboxes have their own criteria: red must be centered on the square, and blue should cover the text label that goes with it. Claude is told not to go further until it has looked at the images, a warning marked CRITICAL. These rules form the manual image inspection in FORMS.md of the research-agent PDF skill in anthropics/claude-agent-sdk-demos.